Deleting cached M5Stack firmware does no harm, since the following run simply re-downloads it. Files in that cache get an MD5 check at write time and another whenever a cached copy is reused. They are stored in `~/.cache/m5-onboard/` (or `$XDG_CACHE_HOME/m5-onboard/`), a directory made with mode 0700 when it does not yet exist. This is the firmware cache of m5-onboard, the device-provisioning skill in the cwc-makers plugin.